Three values from the claimed item and two from your own configuration describe a unit of work to a self-hosted Claude Managed Agents worker in Python. Each item yielded by `async for work in client.beta.environments.work.poller(...)` supplies `work_id=work.id`, `session_id=work.data.id` and `work_secret=work.secret`, the last of which lets the worker mount the session's memory stores. Your code adds `environment_id=environment_id` and `environment_key=environment_key`, the same pair given to the poller. All five go into an awaited `handle_item` call.